# Pairing conversation: a Go developer builds `ant` from source

Priya works in Go and prefers compiling her tools. Marco has used the Claude API before and is helping her set up `ant`, its command-line tool, on her laptop.

**Marco:** Check your toolchain first. Building `ant` from source takes Go 1.26.11 or later. If yours qualifies, run this:

```bash
go install github.com/anthropics/anthropic-cli/v2/cmd/ant@latest
```

**Priya:** It finished, but my shell can't find `ant`.

**Marco:** The binary went into `$(go env GOPATH)/bin`. When that directory is missing from `PATH`, add it:

```bash
export PATH="$PATH:$(go env GOPATH)/bin"
```

**Priya:** Found. Do I need an API key now?

**Marco:** Not for this. On a development machine, the recommended route is `ant auth login`. A browser opens, and since it's your first sign-in you choose a workspace. You belong to two organizations, so you select one of those before the workspace.

**Priya:** Signed in. How do I ask Claude something?

**Marco:** Use `ant messages create`, which calls the Messages API. The keys and the role inside `--message` don't need quotes.

```bash
ant messages create \
  --model claude-opus-5-6 \
  --max-tokens 1000 \
  --message '{
    role: user,
    content: "Explain goroutines in two sentences."
  }'
```

**Priya:** It printed JSON. Which part is the answer?

**Marco:** Look in the `content` array for a block shaped like `{"type": "text", "text": "..."}`. The `text` value is what Claude wrote. Around it, the top-level object shows `type: "message"`, `role: "assistant"`, the `model` name, and an `id` that begins with `msg_`.